**Weird one: our 1:30 AM agent ran twice on the night the clocks went back. Bug?**

That is expected behavior. Cron schedules on Claude Managed Agents scheduled deployments (beta) match literal wall-clock time in the configured timezone. Most of the time this is convenient: `"0 20 * * *"` in `America/New_York` fires at 8:00 PM local in both EST and EDT.

The daylight saving changeovers are the exception. A local time that occurs twice on a fall-back day fires twice, which is what you saw. A local time that doesn't exist on a spring-forward day, such as 2 AM, is skipped. When a duplicate or missed execution is unacceptable, move the schedule outside the 1-3 AM local window or use UTC.